When a team lead at a utilities help desk is promoted, the help desk's automation developer wants a script to give her new permissions, take away the old set and confirm the result. He has scopes for editing roles in Zoom Contact Center and asks whether they also cover who holds a role.

The granular OAuth scopes reference in the Zoom plugin for Claude lists role membership separately. A scope is a named permission for an app, and three apply here:

```
Assign a role         contact_center:write:role_user:admin
Unassign a role       contact_center:delete:role_user:admin
List users of a role  contact_center:read:list_role_users:admin
```

These name `role_user` and `list_role_users`, whereas endpoints such as Update a role use plain `role`, as in `contact_center:update:role:admin`. His script assigns with the first scope, unassigns with the second and checks with the third.